**1M token context window defaults on Amazon Bedrock**

The 1M token context window is the default in Claude Code on Amazon Bedrock for Fable models, Sonnet 5 and later, and Opus 4.7 and later. No `[1m]` suffix on the model ID is needed. The default holds on the Invoke API and on the Mantle endpoint, which serves Claude models through the native Anthropic API shape. Haiku 5.5 also gets the 1M window by default on the Invoke API. On the Invoke API, Fable models and Opus 4.7 and later defaulted to 200K before Claude Code v2.1.287.